`--cert-duration` defaults to `2160h`, so a server certificate from the MCP tunnels setup component on Claude Platform (research preview) lasts 90 days unless you say otherwise. The flag exists on `setup init`, which generates the first server certificate, and on `setup renew-cert`, which issues later ones. This example asks for a 30-day certificate:

```bash
docker compose run --rm setup renew-cert --output=dir:/path --cert-duration=720h
```